**Q: Our team did one AI impact assessment a while back, and honestly it's pretty rough. What would the ai-governance-legal plugin even do with it?**

It treats the document as a template. The `cold-start-interview` skill in Anthropic's ai-governance-legal plugin accepts a prior impact assessment or risk assessment "even a rough one," and instructs Claude to extract its structure: the section headings, the depth of analysis, the format of risk statements, and what mitigation looks like at your company. That extracted structure becomes the default output format for the `aia-generation` skill, where AIA stands for AI impact assessment.